An inventory-forecasting service runs on Claude Platform on AWS with Legacy ZDR (ZDR stands for Zero Data Retention). Its developer wants stored data to land in storage the company owns and keeps searching the existing workspace's settings for a way to convert it.

The feature is Enterprise Frontier Safeguards (EFS), in beta, which is ZDR for eligible organizations using Claude's most capable models and writes Sealed Safety Data to customer-owned storage. With Legacy ZDR on Claude Platform on AWS, the way in is a new workspace: create one, and select **Enterprise Frontier Safeguards** while creating it. The selection is part of the creation step. An organization with Legacy ZDR on Claude Models on Google Cloud (Anthropic managed) follows the same procedure. The forecasting service then sends its requests from the new workspace.